**Q: I believe an Azure API key is the only way to authenticate the anthropics/commerce-agents shopping agent on Microsoft Foundry. True?**

No, there are two options. `AsyncAnthropicFoundry`, the client you pass to `ShoppingAgent`, takes an Azure API key through `api_key=`, or `azure_ad_token_provider=` for Entra ID. The repository's deployment guide also sets `memory_model="claude-haiku-4-5"` for this platform. Foundry takes the name of a deployment in your resource, and the default names match the dateless first-party ids. This is the API key version:

```python
from pathlib import Path

from anthropic import AsyncAnthropicFoundry
from shopping_agent import ShoppingAgentConfig
from shopping_agent_runtime import ShoppingAgent

common = dict(backend=your_backend, skills_dir=Path("shopping-agent/skills"))

agent = ShoppingAgent(
    **common,
    config=ShoppingAgentConfig(memory_model="claude-haiku-4-5"),
    client=AsyncAnthropicFoundry(resource="your-resource", api_key="your-azure-key"),
)
```